Deciding what to build and what to take off the shelf was settled at Cresta with a hard line. Conversation data and an understanding of customer experience were expertise that only the company could supply, while other capabilities were available ready-made from the Claude Agent SDK. While developing Conductor, its agent that builds other agents, Cresta declined to build anything that fell on the wrong side. The team recommends this practice to others under the heading "Focus on your unique advantages."